Hard-coding token limits for each Claude model is unnecessary, because the numbers can be fetched programmatically. A program that wants a model's limits reads `max_input_tokens` and `max_tokens`, and one that wants to know which features the model supports inspects the `capabilities` object. All three are returned, for every model that is available, by Claude Platform's Models API.